For a Workspace made with Google Cloud credentials, the access token from `gcloud auth application-default print-access-token` fills the `Authorization: Bearer` header, and the project ID sits in the URL:

```bash
curl https://claude.googleapis.com/v1/projects/$ANTHROPIC_GOOGLE_CLOUD_PROJECT/locations/global/claudeOrganization/invoke/v1/organizations/workspaces \
    -H "Authorization: Bearer $(gcloud auth application-default print-access-token)" \
    -H 'Content-Type: application/json' \
    -H 'anthropic-version: 2026-10-21' \
    -d '{"name": "Workspace Name"}'
```

The body is JSON and the version header is `anthropic-version: 2026-10-21`. That request is Claude's Create Workspace endpoint as used on Google Cloud (Anthropic managed).